**What every Notion call needs**

Authenticating a Notion call and stating its API version takes two headers on each request, and a third is added whenever a body is sent. The key travels as `Authorization: Bearer ${NOTION_API_KEY}`, the version as `Notion-Version: 2025-09-03`, and a body is announced with `Content-Type: application/json`. Endpoint paths sit under `https://api.notion.com/v1/`. These conventions are laid out in the endpoint and object reference of the notion-api skill, part of the notion plugin in anthropics/claude-tag-plugins, which names `https://developers.notion.com/reference` as Notion's official docs.